Chasing a bug in a contract-drafting tool, Helen turned logging all the way up and found whole prompts filling her log files. She wants maximum detail from the Claude client without the payloads. In Anthropic's Rust SDK, the `anthropic` crate (public beta), payloads come from one log target, `anthropic::http::body`. At the `trace` level it records request bodies, and response bodies that are not streamed. Known secret fields of JSON are redacted there, but prompts and personal data are not.

This log filter keeps everything else from the crate at `trace` and switches that one target off:

```text
info,anthropic=trace,anthropic::http::body=off
```

When she does need to see exactly what was sent, she enables `anthropic::http::body` at `trace`, remembering that streamed response bodies won't appear in it.